Each `inference.provider` value on a self-hosted Claude Managed Agents server has its own step for a model newer than the server's release:

* `anthropic` or `bedrock`: usually no step, because the server finds the model in the provider's model list.
* `vertex` or `foundry`: add the model to `model_id_overrides`.
* `gateway`: add the model to `model_map`, which every model needs.

Restart your servers if you changed a setting.